**Which beta flag and attestation do I pass to mark a new customer as EFS-eligible?**

For Enterprise Frontier Safeguards (EFS, in beta) on Claude Models on Google Cloud (Google managed), this Python call creates the end customer's user profile and marks it as eligible at once. It needs the ID of Anthropic's eligibility list and your default workspace's ID:

```python
client = anthropic.Anthropic()

profile = client.beta.user_profiles.create(
    name="Example Co",
    policy_attestations={
        "efs_edc_20261119": {
            "type": "list",
            "eligibility_list_id": "elst_011CZkZEw1jJdr7oATSiWoB2",
        },
    },
    workspace_id="wrkspc_01JwQvzr7rXLA5AGx3HKfFUJ",
    betas=["platform-efs-attestation-2026-11-05"],
)

print(profile.id)
```

The printed ID starts with `uprof_`; store it. This form fits a new end customer who uses your product and your bucket. Other situations differ: a customer who already has a profile, for example, gets it marked as eligible instead of a new one.